# Zoom iOS Meeting SDK: Questions on Package Gaps and Upgrade Checks

The answers here come from the Zoom plugin, a partner-built Claude plugin in Anthropic's `knowledge-work-plugins` repository. Its Meeting SDK skill includes a reference titled "iOS Versioning and Compatibility".

**Which package do the plugin's observations describe?**
The reference lists `v6.7.5.33005` as the local SDK package it observed. Its docs baseline is the iOS Meeting SDK documentation tree that was current when its crawl captured it.

**Does the package's `README.md` lead to the iOS documentation?**
It does not lead there directly. The link in the package's `README.md` goes to the generic Meeting SDK docs root, while the iOS platform docs are at `/meeting-sdk/ios/`. The plugin files this mismatch among its contradiction and drift notes.

**Can the bundled changelog serve as a release history?**
According to the plugin, the package's changelog file does no more than link externally. Its advice is to maintain your own integration delta notes per release, that is, notes on what each SDK release changed for your integration.

**What needs checking when the SDK version changes?**
Two checks are named. One is to verify again that category and protocol methods are available after the upgrade. The other is to re-test background and audio interruption flows, which the plugin asks for on every upgrade.

| Package file | What the plugin noted | What to use |
|---|---|---|
| `README.md` | Points to the generic Meeting SDK docs root | `/meeting-sdk/ios/` |
| Changelog file | Only links externally | Your own delta notes for each release |